`__init__`, `execute_command` and `restart` are the three methods of `BashSession`, Anthropic's example Python class for the Claude API bash tool. The constructor uses `subprocess.Popen` to start one long-lived bash process, with `stdin=subprocess.PIPE`, `stdout=subprocess.PIPE` and `text=True`. `execute_command(command)` runs a command in that process and returns the collected lines through `"".join(output)`. The last method replaces the shell:

```python
def restart(self):
    self.process.kill()
    self.process.wait()
    self.__init__()
```

The class includes no timeout, and a complete implementation has to add one.